A clinical trial protocol drafted by Claude should go to the team's experts for three kinds of review: clinical, regulatory and legal. Separately, a biostatistician should confirm the sample size. These reviews are needed because the draft that Claude produces with the sample Clinical Trial Protocol skill is not medical, legal or regulatory advice.